**Does a subagent's live text need different handling code?**

No rewrite is necessary. A function that gathers text fragments and swaps them for the final message works on any stream in a multiagent Claude Managed Agents (beta) session, because thread streams and the session-level stream emit identically shaped `event_start` and `event_delta` events. Opting in is identical too: `event_deltas[]` with `agent.message`, `agent.thinking`, or both, where `agent.thinking` yields only a start signal and no deltas. The code is shared, but the state is not. A client with three open connections runs three accumulator instances, one per connection.